Zoom Marketplace event subscriptions for a Zoom Rivet app come with two rules in the rivet-sdk skill of the partner-built Zoom plugin. The endpoint URL must target each module's receiver port, the receiver being the part of a Rivet module client that takes in webhooks. The endpoint path should include this segment:

```text
/zoom/events
```

Wiring these subscriptions is the sixth step of the Rivet lifecycle and follows starting the servers.